A senior partner has just had Claude connected to her firm's case records and is looking at an empty message box, unsure how to phrase a first request.

The listing for 8am MyCase, the plugin that links Claude to 8am's legal practice management software MyCase, suggests three prompts, with sample case names that she can replace with her own:

- "What's on my calendar this week, and which of my cases have deadlines coming up?"
- "Catch me up on the Johnson case: status, recent notes, open tasks, and what's been billed so far."
- "Find the signed engagement letter for the Smith matter and pull out the fee terms."

All three look up information without changing anything. The third involves reading a document's contents, and document text extraction and content search depend on the firm's MyCase plan.